**A flag is disabled by managed settings: in Xcode and elsewhere**

Seeing in Xcode that Claude Code's `--plugin-dir` or `--mcp-config` flag is disabled by your organization's managed settings calls for one specific request: have your administrator allow Xcode's MCP server. Outside Xcode, there are two options. You can get the plugin through a marketplace your organization has approved, or you can request removal of the setting that turns off loading from arbitrary paths, which is `disableSideloadFlags`.